**We upgraded the Claude Agent SDK and now `query()` fails immediately over our skills list, before anything starts. It never complained before. What changed?**

Newer SDK versions validate the `skills` option up front. If any entry can't work as an exact skill name, `query()` refuses the list before it launches the Claude Code process. The TypeScript Agent SDK didn't run this check before 0.3.221, and the Python Agent SDK didn't run it before 0.2.129, so an upgrade across those versions can expose an entry that previously went unchecked.

TypeScript throws an `Error` and Python raises `ValueError`, and both state the rule the entry broke. Look for empty names, wildcard forms such as `docs:*`, whitespace padding, or names containing parentheses, commas, or control characters, then replace each with the exact skill name.